**Q: My database MCP server hides `query` and `list_tables` until the model calls `connect_database()`, then adds them to the tool list. A colleague says that's no longer OK. How do I keep the ordering?**

Your colleague is right. SEP-2567 (created 2026-03-11) no longer permits a Model Context Protocol server to change `tools/list` results as a side effect of other requests, and this is its example of the pattern. List `query` and `list_tables` unconditionally, and have both take a `connection_id` argument that `connect_database()` returns. Express the dependency in each tool's input schema and description, not in the list result. When `query` arrives without a valid `connection_id`, fail it with an error directing the model to call `connect_database()` first.